Having HIPAA readiness enabled rules an organization out of one Claude API beta: the webhooks that belong to the organization rather than to a workspace and are created at `POST /v1/organizations/webhooks`. The operation is gated by the `webhooks-2026-10-07` value of the `anthropic-beta` header and by Anthropic switching it on per organization. The feature that such an organization cannot use is called organization webhook endpoints.